A game developer keeps his Claude Code plugin in a git repository and attaches builds to releases. A few friends want it, but he hasn't set up a marketplace, the catalog that would let them install by name.

Because the plugin is in git, they have two ways to get it. They can clone the repository and load the checkout, for example for one session with `claude --plugin-dir ./deploy-helper` pointing at the clone. Or they can start Claude Code from their shell with `--plugin-url` aimed at a `.zip` that he attached to a release.

Neither way updates itself. When he ships a new version, his friends have to pull the repository or download the `.zip` again. If he later wants them to install by name and update with a command, he can publish through his own marketplace.